Claude Fable 5.1 set many of the baseline rules that Claude Fable 5.2 and Claude Mythos 5.2 keep without change:

- Adaptive thinking, where the model decides when and how much to think, is always on.
- Effort, which controls thinking depth, defaults to `high`.
- Prefilling the assistant message returns a 400 error.
- Forcing a tool call returns a 400 error.
- `temperature`, `top_p`, and `top_k` are omitted.
- Structured outputs are unavailable in organizations with customer-managed encryption keys (CMEK).
- Data retention of 30 days is required.